A developer building inside the Zoom client is pointed to the Zoom Apps SDK. Someone who wants a fully custom video experience is pointed to the Video SDK, and someone embedding Zoom meetings into their own app is pointed to the Meeting SDK. These three pairings appear in the decision framework of choose-zoom-approach, a skill that ships with the partner-built Zoom plugin in Anthropic's knowledge-work-plugins repository.